**Q: Can a request to the advisor model just not get answered? And if so, did Anthropic drop those cases from its coding results?**

It can go unanswered. In an advisor pairing, the executor does the task and consults a second model for advice. On Anthropic's internal agentic-coding benchmark, a Claude Opus 5.5 executor at `high` effort requested 1.39 consultations per attempt from its Claude Fable 5.1 advisor and received 1.35.

Two kinds of failure were handled differently in those September 19 to 20, 2026 runs. The 279 attempts in which the advisor was turned away under load were re-run. Attempts whose consults timed out were kept in the results, as they had been in the August runs. The pairing's 90.1% score therefore includes attempts where the executor asked for advice and a consult timed out.